A `resources` list with several dictionaries mounts several files in one Claude Managed Agents session (beta). Every dictionary has its own `file_id`, taken from an earlier upload, and may set its own `mount_path`. The Python example below mounts a dataset, a configuration file and a source file, and the same pattern extends to the supported maximum of 500 files in a session.

```python
resources = [
    {"type": "file", "file_id": "file_abc123", "mount_path": "/data.csv"},
    {"type": "file", "file_id": "file_def456", "mount_path": "/config.json"},
    {"type": "file", "file_id": "file_ghi789", "mount_path": "/src/main.py"},
]
```